**Does `zoom` need its own result class, separate from `screenshot`? And is the pointer location sent as JSON?**

No to both. In the beta computer toolset for the Python and TypeScript Claude SDKs, `zoom` and `screenshot` share one type, `BetaScreenshotResult`, and each call reaches Claude as one image block. The pointer tool, `cursor_position`, returns `BetaComputerCursorPositionResult`, which Claude reads in the form `X={x},Y={y}`.

```typescript
protected override async cursor_position(
  ctx: BetaToolsetCallContext,
  input: BetaComputerCursorPositionInput
): Promise<BetaComputerCursorPositionResult> {
  const { x, y } = await this.display.cursor();
  return { x, y };
}
```

In this TypeScript driver method, `display` is your own desktop object. Those three are the tools with typed results. Every other tool returns nothing or one line of text.